A recruiter named Dana uses a saved prompt to estimate the cost of new hires, but the role and the headcount change with every request. She has ended up asking for a near-identical copy of the prompt for each role.

One custom slash command with parameters replaces the copies. In the Claude Agent SDK, a custom slash command is a markdown prompt template in `.claude/commands/`, and its prompt can take values from the user's query in two ways. `$ARGUMENTS` stands for the full argument string, while `$1`, `$2` and so on stand for positional arguments.

For Dana, positions fit, since she supplies two separate values. The prompt body might be:

```markdown
Estimate the budget impact of hiring $1 people for the $2 role.
```

Typing `/budget-impact 3 backend` fills in both. A command that takes a free-form sentence, such as a question to analyze, uses `$ARGUMENTS` to receive the whole string.